**Rules for naming a Claude Tag Bundle credential**

*To tell my credentials apart, I wanted to paste the start of an `sk-ant-` key into the name, with a second line for notes. Any reason that wouldn't work?*

Both ideas break the rules for `display_name` in the Claude Tag API (beta, Claude Enterprise only). That required string has three constraints. It has to fit on a single line, so the notes line is out. It must not contain the text `sk-ant-`, which rules out the key fragment. And it can't be blank.

A short descriptive label such as `Cloud Storage reports` satisfies all three. If the API refuses the name in a request that adds a credential, none of that request is stored, so fix the name and send it again.